**Worked example: rolling out a design system in Claude**

Priya, a designer on a Team plan, has built a design system in Claude so that her company's decks and designs use its colors, type and components. (Design systems are in beta on Pro, Max, Ultra, Team and Enterprise plans.) She isn't an owner of the organization; Marcus is.

**Testing.** Because the design system has content saved in it, it already appears in her + > Design system menu. She asks for an ordinary quarterly update deck and says nothing about the brand. A deck that looks like the company shows the design system is working. Hers is close but not right, so she adds finished decks and product screenshots (syncing from code is another option), then tells Claude exactly what to change.

**Review.** So far only Priya can use it. She selects Share at the top of the design system's page and invites two colleagues, giving edit access to the one who should be able to change it. Both find it under Shared with you in their + > Design system menu.

**Everyone.** In Share, Anyone at [your organization] and Default design system are grayed out for Priya, since both are for organization owners. She invites Marcus with Owner access. He sets the audience to Anyone at [your organization] and confirms, which puts it in every teammate's menu.

**Default.** Marcus then turns on Default design system in Share; Set as default in Settings > Design systems does the same. Had he tried before sharing with everyone, he would have seen "This design system can't be the default yet". An organization has one default, so this replaces any earlier one.